**Q: I'm new to Anthropic's commerce-agents repo and a bit nervous. If I ask the merchant agent to fix a product description, it changes the live listing right away, doesn't it?**

No. The catalog-listings skill, which guides the merchant agent's work on listing content in anthropics/commerce-agents, gives Claude a workflow that ends short of publishing. Claude is to read the listing record, write the weak or missing content out in full, and stage the result with the `stage_listing_update` tool. Staging means the edit is held as a proposal. The live listing changes only after the operator, the staff member working with the agent, approves it. Until that approval, the existing title, description and attributes stay as they were.